Railway timetable posters pack hundreds of small numbers onto one sheet, and a transit app's developer is hunting for a setting that makes Claude keep more detail from the photos. No such switch is needed, because the choice of model decides the resolution tier.

| Tier | Models | Max long edge | Max visual tokens per image |
| --- | --- | --- | --- |
| High-resolution | Claude 4.7 and later, such as Claude Opus 5.6 | 2,576 px | 4,784 |
| Standard | All others, such as Claude Haiku 4.5 | 1,568 px | 1,568 |

A visual token is one 28×28-pixel patch of the image. High resolution is automatic on the listed models, with no beta header and no client-side opt-in. Setting `model="claude-opus-5-6"` in an ordinary Messages API request is enough. A poster photo that exceeds either limit of its tier is still downscaled by default, and high resolution can cost up to roughly three times more visual tokens.